# How to follow a Sealed Safety Data object through a Cloud Storage bucket

These steps are for teams that use a Google Cloud Storage bucket as customer-owned storage for Enterprise Frontier Safeguards (EFS), which is in beta. Sealed Safety Data is the set of prompts, responses, and model reasoning that Anthropic writes in its own encrypted format for automated safety monitoring. Your team can't read it, even in storage you own.

1. **Start with the retention period.** On Claude Platform and on Claude Models on Google Cloud (Anthropic managed), this data remains in your bucket for only a limited number of days once a request has been sent. EFS calls that span the retention period, and it tops out at 28 days.
2. **Read the number as a ceiling.** The wording is "up to 28 days". It marks an upper limit, and the count begins when you send the request.
3. **Identify what performs the deletion.** In Cloud Storage, the bucket's own lifecycle rules do this work. They delete each object of Sealed Safety Data after it's 28 days old.
4. **Allow for a second stage.** Deletion and permanent removal are separate events. The lifecycle rules permanently remove an object at least a day after deleting it.

As an example, take an object created on March 1. It turns 28 days old on March 29, and the lifecycle rules delete it after that point. If the deletion happens on March 29, permanent removal comes on March 30 at the earliest. Because "at least a day" is a minimum, the removal can also come later than March 30.